The `mac-agent-hygiene` skill is part of MSApps Mac Agent Hygiene, a Claude marketplace plugin for Macs that run Claude Code agents. According to its description, the skill should be used when the user makes requests such as "clean up the Mac", "the disk is full", "free disk space", "why is my Mac full", "stale worktrees", "remove old worktrees" or "install the hygiene agent".